Tunde, a backend developer, starts most mornings in a terminal with the Claude Code CLI. By afternoon he prefers working in his editor or in a desktop window, and he had been retyping a summary of the morning's debugging each time he moved.

Two other surfaces can pick up that work. The Claude Code VS Code extension shares the CLI's conversation history, so a conversation he began in the terminal is part of the history the extension uses. The desktop app can also resume a Claude Code CLI session.

A session is a saved conversation tied to a project directory, which Claude Code stores locally as he works. Tunde can therefore go back to the morning's session from VS Code or resume it in the desktop app, rather than opening a fresh conversation and restating the problem.